# On-call sign-off interview: verifying a Helm MCP tunnel in Claude Enterprise

A new engineer, Noor, answered these questions before joining the rotation for a Claude Enterprise MCP tunnel that reaches Anthropic through an HTTP forward proxy.

**Lead:** The proxy is configured and the Helm deployment is finished. What does verification involve?

**Noor:** It has two stages. I search the log of the tunnel client, the container that connects to Anthropic, for `relay authenticated` and `at capacity`. After that, I test the tunnel with a tool call.

**Lead:** Show me the commands for the first stage.

```bash
kubectl -n mcp-tunnel get pods -l app.kubernetes.io/component=gateway
kubectl -n mcp-tunnel logs -l app.kubernetes.io/component=gateway -c tunnel-client --prefix --tail=-1 |
  grep -E "relay authenticated|at capacity"
```

**Lead:** What do the two have in common?

**Noor:** Both pick the tunnel's pods with the selector `-l app.kubernetes.io/component=gateway`. The first reports readiness and the second reports on the connection. If the install has another install name, I put that name where `mcp-tunnel` appears.

**Lead:** Which credential does `relay authenticated` vouch for?

**Noor:** The connect token. The line means that Anthropic accepted it.

**Lead:** Suppose you see those lines. Is that a pass?

**Noor:** Not yet, because Helm has three expected results. Every pod has to show `2/2` in the `READY` column, the `relay authenticated` lines have to list our route names, and there can't be an `at capacity` line.

**Lead:** Would a Docker Compose install be judged the same way?

**Noor:** It is judged on the two log results alone, the route names and the absence of `at capacity`. The `2/2` result belongs to Helm.

**Lead:** What if the output doesn't match?

**Noor:** I look up the case under Check the connection.